A grocery chain's audit script fires about 400 lookups at once each morning to check how Claude is configured across its stores' Slack channels. The first batch succeeds, and then `429 Too Many Requests` fills the log.

The script has used up the read budget of the Claude Tag API, a beta API for Claude Enterprise organizations that manages Claude Tag in Slack. Every `GET` request counts as a read. The organization can send a burst of 120 reads, and the budget then refills steadily at 2 per second. From a full budget, the 280 lookups beyond the burst need roughly 140 seconds.

The developer should pace requests at no more than 2 per second after the opening burst. On any `429`, the script waits for the number of seconds in the `retry-after` header and resends the request.